"Fast mode disabled · Out of usage credits" is the notification that Claude Code shows in an interactive session when usage credits run out while fast mode is in use. Along with the notification, Claude Code turns fast mode off, and rejected requests are retried at standard speed and pricing. The user's saved fast mode preference doesn't change. Running `/fast` turns fast mode back on.